**Q: Campfire is just a chatbot for asking about finance data, right? It doesn't handle the actual accounting?**

A: No, the chat side is one part of a wider accounting product. Anthropic's case study on Campfire, an accounting software provider for high-growth tech companies, says the company's Claude-powered platform includes five things: invoicing, billing, revenue accounting, financial statements, and AI-powered conversational reporting. The first four are core accounting functions. The conversational part appears in Ember AI, Campfire's chat interface, which lets users query financial data in natural language.